**Choosing an advisor model in Claude Code with Fable access**

Organizations with Fable access regained an advisor choice in Claude Code 2.1.232. Usage-credits consent for it is arranged by running `/model fable`, while the advisor itself is offered under `/advisor`. The condition on organizational access is part of the change, so the option was restored for those organizations specifically. The model that came back to the advisor list in that release was Fable 5.